**When a new model comes out, I just check its public benchmark scores to see whether it'll help my research. Isn't that enough?**

Public scores say little about your own work, which is the premise of "Set benchmarks for the progress that matters to you," a section of the Claude Academy course AI Fluency for Scientists (beta). Since new models appear often, the section gives you a repeatable way to measure whether AI is improving at the tasks you care about. It also has you decide ahead of time what you will do when it does improve. You end up with your own five-task benchmark, which tells you in minutes whether a new model is better at your work.